# Monthly routine: seats and credit in a Claude for Government organization

This routine covers capacity work in the Claude for Government Admin Console and reflects the November 2026 releases.

**First, read the credit position.** Release 2026.11.10.1 reworded the spend alert banner and email so that the figure is the credit left, where it used to be the credit used. Then check beside the credit balance on the **Billing** or **Analytics** page. From 30 days before credit expires, a note added in that release gives the expiring amount and the date.

**Second, compare seats with real use.** Release 2026.11.03.1 narrowed the meaning of an active user on the Analytics page and in the Organization Analytics connector: Claude must have answered at least one of the member's requests in the period. Merely opening Claude Desktop doesn't count, and the rule covers past periods too.

**Third, confirm free seats before new hires arrive.** Under release 2026.11.05.1, group mappings, which tie a directory group to a seat tier, apply at first sign-in for members the directory has already synced with that email. Anthropic-managed seat tiers gained **New members start here**; while it is on, new members outside every mapped group start on that tier or get no seat. A full tier has two consequences, whether it is the mapped one or the starting one. A member who signs in gets no seat, and directory sync (SCIM) doesn't add or re-enable the member.

**Fourth, enter any changes as plain numbers.** A breaking change in release 2026.11.10.1 means settings, seats, and seat tiers take `1000` and reject `1e3`. An out-of-range number shows an error even if it was saved earlier, though an error on a saved number changes nothing for members.